Edits to a draft often reveal concrete preferences: never opening with "Hope you're well," choosing "folks" over "team," putting the ask ahead of the context, or signing internal mail with only a first initial. To make future drafts follow them, a person in Claude Cowork names each preference, asks Claude to save them as rules, and has the edited draft added to the examples. All of it goes into their `/my-voice` skill, the saved profile of how they write.